When an agency takes on a new client, its operations coordinator Hana does the housekeeping on Bitrise: set up the new app, organize the colleagues who will work on it, gather the people who will try early versions, and remove an app from a finished project. She wants to know whether an AI assistant could be given these jobs.

The tool list for Bitrise MCP, a plugin in the Claude marketplace, has a pair of tools for each kind of object. For apps, there are `create_connected_app` and `delete_app`. For her colleagues, `create_workspace_group` makes a group in the workspace and `add_member_to_group` puts a member into a group. The people trying early versions are testers, and they have their own pair: `create_tester_group` and `add_testers_to_tester_group`. Workspace groups and tester groups thus appear under different tool names.